To get decades of organizing and rights knowledge into the hands of nannies, house cleaners, and home care workers at the moment of need, the National Domestic Workers Alliance developed an AI support tool. Claude is the model underneath it, and governance belongs to the domestic workers who are served by it. The tool is called Ask Aya.